**How do I rename a memory in a Managed Agents memory store? Delete it and create it again?**

You don't need to. In Claude Managed Agents (beta), a memory is a text document inside a memory store, and UpdateMemory can change its `path`, its `content`, or both in one request:

```
POST /v1/memory_stores/{memory_store_id}/memories/{memory_id}
```

For a rename alone, send only the new path:

```json
{"path": "<new path>"}
```

Add `content` to the same body to rewrite the text as well. Note how the target is addressed. Update finds the memory by its `mem_...` ID in the URL, so the `path` in the body is the new location. Create works differently, since it addresses a `path` and returns `409` if that path is taken.